**Two questions for trimming a skill**

"Does Claude really need this explanation?" and "Does this paragraph justify its token cost?" are the tests that a skill author can put to every piece of information in a draft. They follow from assuming by default that Claude is already very smart, so that only context Claude lacks belongs in the skill. Where a point has to be made, a concise example is preferred to a verbose explanation. This advice belongs to skill-creator, the skill-writing guide in Anthropic's financial-services repository.